Object versions are left in place by one of Anthropic's IAM roles even though it has read, write and delete-marker access under `slab/`, `media/` and `slab-manifest/`. This applies to Enterprise Frontier Safeguards (beta) customer-owned storage on Amazon S3. Listing for this role covers those three prefixes plus `inventory/`, and for unfinished multipart uploads it extends to the entire bucket. With `kms:GenerateDataKey` and `kms:Decrypt` on the bucket's KMS key, this role is the one whose name ends in `maintenance`.